Daniel handles a sales kickoff on Zoom Events. Staff book places in breakout workshops through a company form, and some later cancel. He wants the form to add a booking, show the current ones and remove cancellations. The Zoom Events API calls these session reservations, and the partner-built Zoom plugin for Claude lists three operations for them on a single path:

```
/zoom_events/events/{eventId}/sessions/{sessionId}/reservations
```

The HTTP method decides the action. POST adds reservations (`AddSessionReservations`), GET lists them (`ListSessionReservations`), and DELETE deletes them (`DeleteSessionReservations`). Daniel's form therefore builds the same URL for each workshop from the event ID and session ID, prefixes it with `https://api.zoom.us/v2`, and switches the method to match what the employee asked for.